Relying on a default is something to revisit when moving Messages API code to Claude Opus 5.6. Teams coming from Claude Opus 5, 4.8, 4.7, 4.6, 4.5, Claude Sonnet 5.5, or Claude Sonnet 5 should state the effort level in the request. Teams coming from Claude Opus 5.5, 5, or 4.6 should also find and review the requests that call for fast mode.